**Version requirements for `AGENTS.md` in Claude Code**

`AGENTS.md` loading, which lets Claude Code use a repository's `AGENTS.md` as project instructions, needs v2.1.277 or later. Confirm the installed version with:

```bash
claude --version
```

Meeting that minimum isn't enough for every session. Before v2.1.281, some sessions couldn't load the file either, including sessions on Amazon Bedrock and sessions with telemetry disabled. If you are on a version older than v2.1.281 and the file isn't loading, update to v2.1.281 or later.